**Q: I thought installing the Claude app in Canvas was the whole job. A colleague says there's still something to switch on in Claude itself. Is that true?**

Your colleague is right. The Claude LTI integration also has to be turned on in Claude for Education. Sign in to Claude for Education as an administrator and go to **Organization settings > Connectors**, at https://claude.ai/admin-settings/connectors. Find **Canvas** in the list and click "Enable." A settings modal then pops up asking for details from Canvas LMS. This is the third and final stage, after creating the Claude LTI Developer Key and installing the app in Canvas, and it is done by a Claude for Education administrator.